An organization that wants to hear from its own team about how Claude is helping can put that question to members inside Claude itself. Admins pick the questions and decide who receives them, and members answer on a short card that appears during their work. The feature that does this is called in-app surveys, and it has reached general availability for Claude Enterprise accounts.